**Reaching the object that controls a feature**

Controlling a feature in the Zoom Video SDK for Linux takes one step from the SDK object, with no session or user lookup in between. Media features use `getAudioHelper()`, `getVideoHelper()` and `getShareHelper()`. Chat uses `getChatHelper()`. Recording, streaming and transcription use `getRecordingHelper()`, `getLiveStreamHelper()` and `getLiveTranscriptionHelper()`. Custom commands use an `IZoomVideoSDKCmdChannel*`, which is returned by `getCmdChannel()`.

```cpp
IZoomVideoSDK* sdk = CreateZoomVideoSDKObj();
IZoomVideoSDKCmdChannel* cmd = sdk->getCmdChannel();
```